**I installed the Claude Python SDK expecting it to launch a browser for the browser use tool. Where's the bundled one?**

There isn't one. The beta browser and computer toolsets in the Python and TypeScript SDKs ship without a browser, a desktop, a ready-made driver or a URL policy, and all four come from you.

What the SDK does is connect Claude to your environment. It runs the checks you configure, forwards each passing call to your driver (the code operating the browser or desktop), and builds the `tool_result`.

The quickest start is a provider's driver. If none fits, write one using a browser automation library such as Playwright. The claude-quickstarts repository has an example browser driver that controls Chromium over the Chrome DevTools Protocol, though it isn't production code.